An online tutor-matching service is drafting its support playbook, and one entry reads: "Parent wants us disconnected from their Claude account." The team needs every available route listed.

With signing in with Claude (beta), the lasting link between the app and an account is a sign-in connection, and ending it is called unlinking. Three routes exist:

1. The app sends the user's newest refresh token as `token` to the revocation endpoint, `https://auth.claude.com/v1/oauth/revoke`, with its client ID and client authentication.
2. A developer unlinks by connection ID in the Claude Console.
3. The parent unlinks the app on claude.ai.

The playbook needs a warning beside all three: an unlink can't be undone, whichever route is used. Linking again requires the parent to sign in and approve offline access, which lets the app keep its access and makes a new connection.